Telescope owners ask about mirror alignment, while gift buyers ask about invoices, and one astronomy retailer sorts both with a single prompt sent to `claude-haiku-5-5` on the Claude API. Each time the developer adds detail about optics, the prompt grows for tickets that have nothing to do with optics.

A hierarchy of classifiers suits this case. A top-level classifier chooses a broad category, and a sub-classifier under that category refines the choice. The gain is greater nuance and accuracy, because the developer can write a different prompt for each parent path. The optics path carries only optics wording and examples, and the billing path carries only billing ones, so classification is more targeted and context-specific.

The cost is time. Multiple classifiers can increase latency, and Anthropic recommends building such a hierarchy on the fastest model, Haiku.